`page_age` is the field of a `web_search_result` that says when the site was last updated. It sits beside three others in results from the Claude API's web search tool: `url` and `title` identify the source page, and `encrypted_content` is what the API decrypts on later requests to restore the search results in Claude's context.

```json
{
  "type": "web_search_result",
  "url": "https://en.wikipedia.org/wiki/Claude_Shannon",
  "title": "Claude Shannon - Wikipedia",
  "encrypted_content": "EqgfCioIARgBIiQ3YTAwMjY1Mi1mZjM5LTQ1NGUtODgxNC1kNjNjNTk1ZWI3Y...",
  "page_age": "April 30, 2025"
}
```

The encrypted value must be returned unmodified, or the request fails with a 400 validation error.